A platform lead is reviewing a pilot before more departments join it. The pilot serves per-employee skills and MCP servers to the Claude add-in in Office, and the access table still holds the sample names it came with. He asks what should change.

The pilot runs the Python reference bootstrap server from Anthropic's `anthropics/financial-services` repository, where that table is `RULES` in `config.py`. Its README advises two changes.

First, the group and user names in `RULES` are placeholders. They should be replaced with the company's real Entra Object IDs, which are GUIDs that identify users and groups.

Second, `RULES` is held in memory. The README advises swapping it for the organization's real source of truth, and gives a database or a config service as examples.